Two colleagues at a software firm pay for Claude themselves under their work addresses. Rafael has Max, which he did not buy through the Apple App Store, and Jun has Pro, which she did. Their employer is moving everyone into its Claude Enterprise workspace, and both want to know whether they'll keep being billed.

The move is a domain claim, an Enterprise-only process that migrates personal accounts on a verified domain within 30 days. At the deadline, paid Pro and Max subscriptions are automatically canceled with a prorated refund, and any usage credits remaining on the account are refunded too. Rafael doesn't have to cancel anything.

Jun's case differs. Domain claiming can't cancel App Store subscriptions, so anyone who purchased Pro or Max through the Apple App Store has to cancel the subscription themselves. Jun does that through her Apple ID settings.